**Troubleshooting: a session on Amazon Bedrock stops making progress**

*Applies to Claude Managed Agents on Amazon Bedrock (beta).*

**Symptom.** A session goes quiet at a tool call and stays that way. The same client ran to completion against the Claude API.

**Likely cause.** The call is waiting for approval. A permission policy decides whether a tool call needs approval, and a toolset gets a default one when its `default_config` sets none. On Amazon Bedrock the agent toolset (the built-in tools) and MCP toolsets default to `auto`, which lets a call run unapproved, wait for approval, or be denied. Where `auto` isn't available, the default is `always_ask`, and every call waits. A client written for the Claude API might have no code for this, since agent toolset calls there don't wait by default.

**Confirm it.** Look at `default_config.permission_policy` for each toolset in the response you get when you create or update the agent. It shows the policy that the toolset received. If someone built the agent in the Amazon Bedrock console, read the agent back, because the console sets its own values.

**Fix.** Waiting longer will not help, because the wait has no time limit. The session stays paused until your client does one of two things:

1. It responds to the confirmation request.
2. It interrupts the session.

When several calls are waiting, send one request per confirmation.

**Related symptom: files are missing after approval.** On AgentCore Runtime, which gives each session its own container, a long wait can outlast that container and the files inside it. Answer confirmation requests promptly when the session holds work in its container.